**Q: Version header value for the Compliance API's local sessions list?**

Use `anthropic-version: 2026-10-21`. That is the value Anthropic's example request sets when calling the Claude Compliance API's List local sessions endpoint, `GET /v1/compliance/apps/sessions/local`. In curl, it sits beside the bearer header that carries your compliance API key:

```bash
curl https://api.anthropic.com/v1/compliance/apps/sessions/local \
    -H 'anthropic-version: 2026-10-21' \
    -H "Authorization: Bearer $ANTHROPIC_COMPLIANCE_API_KEY"
```

The header's value is a string. Among the endpoint's listed headers, `anthropic-version` is not marked optional, whereas `x-api-key` is, so include the version header in your request.